# Worked example: one edit to a Claude Desktop configuration, written back safely

An administrator has read the Claude Desktop configuration from the Admin API into `desktop-config.json`, and the file shows `version` 12. She wants to change one setting inside `config`, the organization-wide configuration.

**Step 1: build a write body.** The file can't be posted as it is. A write accepts four fields only: `config`, `status`, `group_settings`, and `expected_version`. The fields `version`, `checksum`, and `updated_at` that came with the read would each cause a `400`. This `jq` command drops them:

```bash
jq -e 'select(.version != null) | {config, status, group_settings, expected_version: .version}' \
  desktop-config.json > update.json
```

`update.json` now has `expected_version` set to 12.

**Step 2: edit.** She changes her setting and leaves `status` and `group_settings` in the file untouched. A write replaces the entire document, so all three of `config`, `status`, and `group_settings` have to be sent.

**Step 3: send.** The key comes from `ANTHROPIC_ADMIN_KEY` and needs the `write:desktop_config` scope.

```bash
curl -sS --fail-with-body -X POST https://api.anthropic.com/v1/organizations/desktop_config \
  -H "x-api-key: $ANTHROPIC_ADMIN_KEY" \
  -H "anthropic-version: 2023-06-01" \
  -H "content-type: application/json" \
  -d @update.json
```

**Possible outcomes.** If nobody changed the configuration since her read, the write succeeds and the response is the stored document. If a colleague saved a change in the meantime, 12 is no longer current and the request fails with `409`, so she reads again and reapplies her edit. Had she removed `expected_version`, the last writer would simply have won. Had she skipped step 2 and posted `update.json` unedited, no new version would have been created.

For an organization with nothing saved yet, `expected_version` is `0`.